**Q: Is there an endpoint that gives me our Claude API spend in dollars, not just token counts? And what unit are the numbers in?**

Yes. For Claude Console organizations, the Cost API endpoint `/v1/organizations/cost_report` returns service-level cost breakdowns. It covers three cost types: token usage, web search, and code execution.

Watch the unit when you parse the response. The currency is always USD, but amounts are decimal strings in the lowest unit, which is cents. A value of `"250"` therefore means $2.50, so divide by 100 before displaying dollars.

The endpoint belongs to the Usage and Cost API, which is a legacy API. Anthropic directs new integrations to the Usage and Cost Analytics API, which is in beta.